**Q: How do you decide where on PD-L1 the binders should land in the Binder Gauntlet sample? Is there a structure for that?**

The site is chosen from PDB entry 4ZQK, fetched as `target/4ZQK.cif`. It is an X-ray structure at 2.45 Å of human PD-1 in complex with human PD-L1, and the site is the PD-1 footprint, the part of PD-L1 that the receptor engages. The PD-L1 chain in 4ZQK covers the design construct (the IgV domain, residues 18–132) with UniProt numbering. The entry has a second job in this sample from Anthropic's life-sciences repository: its PD-1 chain serves as the natural-partner positive control.